**Q: Can I run a turn's computer actions in parallel to save time, and just skip the ones that come after an error?**

No on both counts. When Claude sends several `computer_toolset_20260801` calls in one turn (a batch action), your application runs the `tool_use` blocks sequentially, in the order given, and stops at the first one that fails.

The blocks after the failure aren't executed, but they still get an answer. Reply to each of them with this exact text:

```text
Not executed: an earlier computer action in this turn failed.
```

So if a batch of four fails on the third block, the fourth is answered with that sentence. If your agent loop isn't ready for batches, the computer use tool's parameters provide a way to limit Claude to a single action per turn until it is.